Review preferences, House style, Workflow and Integrations are four groups in the practice profile of the commercial-legal plugin from Anthropic's claude-for-legal repository. Review preferences set redline style, explanation depth and whether a stakeholder summary is produced by default. House style covers document format, signature block, renewal-alert channel and deviation-log format. Workflow holds matter workspace paths, the intake path and renewal watcher cadence. Integrations records the status of Ironclad, DocuSign, Slack and document storage, plus fallbacks. `/commercial-legal:customize` can change each of them.